Duplicate dashboards pose a choice that an unattended run has no one to consult about. If two artifacts share the exact Operations Command Center title, the tie goes to whichever sits at the stored URL, and failing that to the one updated most recently. Both artifacts are then named so the duplication is visible. This question-free handling belongs to the publish step of `morning-plant-pulse`, the overnight reporting skill in Anthropic's Claude for Manufacturing plugin.